Where can Claude read PDFs through an API other than the Messages API? Amazon Bedrock offers such a route, provided that PDFs are given as base64 sources, the only kind it takes. So do the Claude API, Claude Models on Google Cloud (Anthropic managed) and Claude Platform on AWS, which do not carry that base64 limit. All models are included in every case. The API that provides this second path to PDF support is Managed Agents.